A team lead who has mentored many interns wants to start using an AI coding assistant on a large project but doesn't know what to hand it first. Brendan MacLean, principal developer of the protein analysis software Skyline, drew on his experience training lab members. His browser sessions with Claude.ai had started from zero each time, just as new developers did, and that likeness gave him an idea. In his words: "I could introduce Claude through Claude Code to my large project as I would a trainee developer: by explaining enough to achieve a successful limited project and produce improved context for the next iteration." The method has two outputs per round: a finished, limited piece of work, and better written context for the task that follows.